**The `compact-2026-09-04` beta (Claude API, Anthropic TypeScript SDK)**

The `compact-2026-09-04` beta puts the timing of conversation compaction in the developer's hands. Compaction means replacing earlier messages with a summary of them. Under this beta, a request that includes the `compaction` param comes back with one `compaction` block and no reply. That block then takes the place of the messages it summarizes. In the TypeScript SDK, `compaction` is a param of `messages.create()`, and the beta tool runner offers `runner.compactBeforeNextTurn()` to perform the same step automatically.